**Code review: limiting a shared Anthropic CMEK key to two workspaces**

*Change under review.* A team uses one AWS KMS key as the customer-managed encryption key (CMEK) for its Anthropic organization on Claude Platform. It wants only two workspaces to use that key, so it replaces the `AllowAnthropicCMEKCrypto` statement in the key policy. A compartment ID is the identifier the policy uses for a workspace.

```json
{
  "Sid": "AllowAnthropicCMEKCrypto",
  "Effect": "Allow",
  "Principal": {
    "AWS": "arn:aws:iam::915198916910:role/anthropic-cmek-client-us"
  },
  "Action": ["kms:Encrypt", "kms:Decrypt"],
  "Resource": "*",
  "Condition": {
    "StringEquals": {
      "kms:EncryptionContext:anthropic:org_uuid": ["<ORGANIZATION_UUID>"]
    },
    "StringEqualsIfExists": {
      "kms:EncryptionContext:anthropic:compartment_uuid": ["<COMPARTMENT_UUID>"]
    }
  }
}
```

*Grant.* The principal is correct: `arn:aws:iam::915198916910:role/anthropic-cmek-client-us`. The actions `kms:Encrypt` and `kms:Decrypt` and the resource `"*"` also match the expected statement.

*Operators.* Keep them as written. The organization ID sits under `StringEquals`, while the compartment IDs sit under `StringEqualsIfExists`. Both take arrays.

*Placeholders, blocking.* Replace `<ORGANIZATION_UUID>` with the Anthropic organization ID. The compartment array currently has one slot, but two workspaces use this key, so it needs both IDs. A workspace left off the list can't use the key.

*Existing data, blocking.* The author notes that this key is already protecting data. A key in that state needs one more statement in its policy besides the replaced one, and the change doesn't include it yet.